**What reply modes does Terraform show for Claude Tag in Slack, and do any of them come with extra options I can read?**

The `anthropic_beta_claude_tag_slack_workspaces` data source in the Anthropic Terraform provider defines four under `items.settings.reply_mode`: `always_awake`, `automatic`, `mention_only` and `thread`. Each is a read-only nested attribute, and the nested schemas of all four list no attributes of their own, so there are no sub-options inside them.

A reply mode is how Claude takes part in a channel. Only a channel stores one and no settings level passes one on, so `reply_mode` is always null on the workspace items that this data source returns.